**Is it true that quote-build makes Claude run code just to count past orders? Seems like overkill for a handful of jobs.**

It is true. The quote-build skill in Claude for Manufacturing tells Claude to count history in code: how many orders, how many for this customer, how many closed work orders, and across what dates. Each count is a filter run over the data, and each is recorded together with its filter in the figures block defined in `shared/computed-figures.md`. The skill's reasoning is that a line like "Consistent across five orders" written from memory misses the sixth order, and the one that gets missed tends to be the customer's own.